**Q: Once Claude has finished editing my Tella video, I can export it right there in the chat, can't I? I'd rather not switch apps for the last steps.**

Yes, you can. The Tella connector, which brings your Tella video library into Claude, has a key feature that Tella's Claude marketplace listing calls "Share and ship." It covers three closing tasks, all done without leaving Claude: setting thumbnails, adding collaborators and exporting finished videos.

For collaborators, the connector's tool list includes `add_collaborator_to_video`. You ask for each of these steps in plain language, in the same way that you request the edits.